**If Claude strips unsupported statements out of marketing copy, how would I see what got cut?**

Ask it to leave a marker. Claude can be told to review its finished draft, look for a supporting quote for every claim, and retract any claim that has none. Empty `[]` brackets can show where each removal happened. This wording comes at the end of a prompt for a press release drafted from product briefs and market reports:

```text
After drafting, review each claim in your press release. For each claim, find a direct quote from the documents that supports it. If you can't find a supporting quote for a claim, remove that claim from the press release and mark where it was removed with empty [] brackets.
```

The check reduces hallucinated claims but can't guarantee their absence, so validate the critical ones.